**Recording implicit knowledge before or after translation**

Knowledge that old code leaves unstated, such as who frees memory in Zig or what object shape a Python function accepts, can be catalogued either before translation or after it. Mike Krieger chose after: he translated first and audited the result. Jarred Sumner chose before, listing the gaps for Bun up front. Anthropic, reporting on both Claude Code migrations in July 2026, says both approaches may be needed on one project. The file that each engineer produced is called a gap inventory.